**Two colleagues read a one-row permission list in Claude Enterprise**

Priya had called `GET /v1/organizations/rbac_roles/{rbac_role_id}/permissions` on the Admin API, using an Enterprise Admin API key with the `read:members` scope, to find out what a custom role in her Claude Enterprise (claude.ai) organization allowed. A single row came back, and she told Tomás that the role looked nearly empty.

Tomás asked her to read out both halves of the row. Every `rbac_role_permission` object, he said, has a `resource`, which is the thing the permission applies to, and an `action`, which is what it grants there. The resource is one of five kinds: the organization's product features, a connector tool, a connector OAuth scope, one connector, or every connector.

"The resource type is `organization`," Priya said, "and the action is `capability_access_all_ga`."

"Then the role is broad," Tomás replied. "That row is a blanket grant. The API lists it once and does not expand it into a row per feature. It stands for every stable product feature, meaning every feature that is not labeled beta or research preview."

Priya asked what would bring the beta features in. The sibling action, `capability_access_all`, covers every product feature, he said, and it also appears as one unexpanded row.

She started to write "everything" in her notes, and he stopped her. Neither variant includes model access. Neither includes the admin-panel permissions whose names begin with `permission_`. Neither includes `inference_hooks_inspection`, which a role holds only when a row names it. Her role had no such row, so it lacked that permission.

Her final entry read: all stable product features through a blanket row; no beta or research preview features; model access and admin-panel permissions not conferred by this row.